**Rate-limit hints, value search and mid-response diagnostics**

So that agents back off rather than retry when `gh` commands reach GitHub's API rate limit, the Bash tool in Claude Code shows a hint. Typing "vim" into the `/config` search turns up the Editor mode setting, because that search also matches option values. A user need not wait for Claude's turn to end before opening `/doctor`. All three behaviors arrived in version 2.1.116.